Buried in a subtitle-editing tool's repository is a hand-typed table of how much text each Claude model accepts and returns. Someone updates it when they remember to, and the tool uses it to decide how to split long films. The entry for Claude Opus 5 reads 1M tokens of context and 128K tokens of output.

Those two values are correct for Claude Opus 5 (the output figure is the synchronous Messages API limit), but a manual table depends on a person keeping it current. The Models API covers this need: it lets a program query the limits and capabilities of Claude models such as `claude-opus-5`.

The developer can replace the table with a lookup through the Models API and feed the results to the splitting logic. If the tool later migrates to Claude Opus 5.6, it queries that model the same way.